**The Dispositions tag of the Zoom Contact Center API**

Dispositions is a tag with 10 operations, covering both dispositions and disposition sets. For dispositions themselves, GET and POST on `/contact_center/dispositions` list and create them, while GET, PATCH and DELETE on the path with `{dispositionId}` get, update and delete one. The partner-built Zoom plugin's endpoint inventory in anthropics/knowledge-work-plugins shows these five as:

```
GET    /contact_center/dispositions                   listDispositions
POST   /contact_center/dispositions                   createDisposition
GET    /contact_center/dispositions/{dispositionId}   getDisposition
PATCH  /contact_center/dispositions/{dispositionId}   updateDisposition
DELETE /contact_center/dispositions/{dispositionId}   deleteDisposition
```